A graduate student has been given access to some of her department's pathology images, though not all of them. She is thinking of connecting Claude to the imaging platform and asks a labmate whether that would let Claude pull up images she has never been able to open herself.

It would not, according to the Concentriq LS plugin's listing in the Claude marketplace. The listing says of the plugin: "It respects your existing Concentriq permissions, and Claude only works with images you already have access to." Her own permissions in Concentriq set the boundary. When Claude uses the plugin to search, view images or create annotations for her, it works within the images she can already reach, and the rest of the department's images stay outside its scope.